`sshHostAllowlist` took on a new role in Claude Desktop v20.12914.0 (2026-12-31) for deployments that use Claude Models on Google Cloud. The app now gave the hosts on this list a short-lived token from the user's Google sign-in, for Code sessions. The token is good only for Claude. If `inferenceVertexOAuthScopes` allows more than that, no token is sent.